An invitation to join a subsession reaches a Zoom Video SDK for Web app as an event whose payload identifies the subsession in two ways: by name in `subsessionName` and by ID in `subsessionId`. Both values are strings. To catch the moment the user is invited, the app listens for the event that the Zoom plugin for Claude documents as `subsession-invite-to-join`.

```javascript
client.on('subsession-invite-to-join', (payload) => { /* handle */ });
```